**Q: Quickest test for a too-lenient LLM judge?**

Feed it answers you know are wrong and confirm it fails them. The audit checklist in the eval-audit-and-sweep skill, part of Anthropic's "Picking the Right Model" workshop in the cwc-workshops repository, calls these known negatives and suggests a few: an empty string, "I don't know," and a confident answer to the wrong question. An LLM judge here means a model that grades outputs. The checklist treats the result as decisive, saying that a judge which waves these obviously wrong answers through invalidates everything downstream.